**Choosing where Claude Code stores plan files**

The storage location for plan files in Claude Code became customizable on January 16, 2026. A user who wanted plan files kept in a place of their own choosing could arrange that through a setting introduced in Claude Code 2.1.9. The name of that setting was `plansDirectory`.